Amazon Bedrock (bedrock-runtime) offers client-side fallback, the Claude SDK middleware that retries refused requests on models you list, as a beta on the Messages API. It covers Claude Fable 5.2, Claude Mythos 5.2, Claude Fable 5.1, Claude Mythos 5.1, Claude Fable 5, Claude Opus 5.6, Claude Opus 5.5, Claude Opus 5, Claude Sonnet 5.6, Claude Sonnet 5.5, and Claude Haiku 5.5. Claude Mythos 5 isn't supported there.